Someone who keeps monitors, tests, alerts and status pages in Checkly, and who wants to access and manage them from Claude, can find a plugin for that purpose in the Claude marketplace. The plugin is named "Checkly", and its page is at `claude.com/marketplace/plugins/checkly-mcp`. Behind it is an MCP (Model Context Protocol) server that the marketplace page describes as Checkly's official one, called Checkly MCP.